Client View is the full-page form of the Zoom Meeting SDK on the web, loaded from the CDN through the global object `ZoomMtg`. The `build-zoom-meeting-sdk-app` skill, part of the partner-built Zoom plugin in Anthropic's `anthropics/knowledge-work-plugins` repository, lists among its critical web notes that Client View takes over the full page. Its instruction follows from that behavior: the application hosting the meeting should hide its own UI when the meeting starts.